Before you rename an OAuth app or upload a new logo, check the homepage's domain in the Claude Console. Edits like these send a live app back to review, and a change can be sent for review only if that domain is proven. Sign in with Claude (beta) waives the proven domain condition only when all you do is take away the homepage or logo. Taking away the homepage's hostname still limits sign-in to test users.